**Q: "Beyond the basics with Claude Code" is only about writing a good CLAUDE.md, right?**

No, CLAUDE.md is just one of four topics. The Code with Claude session "Beyond the basics with Claude Code" covers these mechanics:

1. Doing the CLAUDE.md file well.
2. Wiring tools into Claude Code with MCP.
3. Packaging a team's knowledge as skills.
4. Using auto mode safely.

The session's description presents all four as what separates basic Claude Code use from "real leverage". Someone interested in connecting tools through MCP, capturing team knowledge in skills or running auto mode safely will find those subjects on the agenda next to CLAUDE.md.